A dispatch in the openshell-policy quickstart of Anthropic's claude-quickstarts repository is recorded before its sandbox exists. When `sandbox create` then fails, the session has left no records, and `shrink`, the command that helps turn what sessions used into a diff of a profile's `policy.yaml`, refuses for the whole window. The architecture document names a better sign that a session really started: the `reverify` entry, which is written after a create.